At sunset, a solar-monitoring service has Claude write each homeowner a plain-language report on the day's output. A scheduler releases all of the reports together, and any failed call is resent after a fixed one-second pause. The evening run fills with 429 errors carrying the code `ramp_limit_exceeded`.

The run is hitting a Claude API ramp limit, a cap on how fast an organization's token usage on a model can grow. Two changes address it.

First, the fixed pause is replaced by the response's `retry-after` header. After a ramp limit 429, the worker doesn't retry until at least that many seconds have passed.

Second, the scheduler stops sending everything at once. A scheduled or bulk job should begin at a low rate with its requests spread evenly. The Message Batches API, which isn't subject to ramp limits, is another route for bulk work.